An agency account manager has dozens of client mockups on claude.ai/design, many with long feedback threads, and she has emailed clients public links to several of them. The standalone Claude Design site is being folded into Claude and stays open until December 14, according to Anthropic's October 8, 2026 announcement. Her projects need nothing from her yet; they keep working in the standalone version until it closes. The feedback is at risk, though. Chats with Claude and comments on projects stay in the standalone version and won't be available after it closes, so Anthropic advises saving them. The links she sent will also break, because public links to standalone projects stop working when the site closes.